For 18 of the 19 models that support programmatic tool calling (Claude running code in a container to call your tools), a developer has at least three platforms to choose from. One model leaves no choice. It is absent from the feature's lists for Microsoft Foundry (hosted on Anthropic), Claude Models on Google Cloud (Anthropic managed), and Claude Platform on AWS, so the route is the Messages API on the Claude API. That model is Claude Mythos Preview.